An online guitar teacher has asked Rafael, the developer behind her lesson site, for a button that swaps from her face camera to a second camera aimed at her hands. He also needs basic camera on and off controls and a way to show the student.

In the Zoom Video SDK for Web, all of this runs through the media stream from `client.getMediaStream()`, fetched after joining. The Zoom plugin in Anthropic's knowledge-work-plugins repository lists the paths in its singleton hierarchy guide:

```javascript
client.getMediaStream().startVideo()
client.getMediaStream().stopVideo()
client.getMediaStream().attachVideo(userId, quality)
client.getMediaStream().detachVideo(userId)
client.getMediaStream().switchCamera(deviceId)
```

`startVideo()` and `stopVideo()` turn the camera on and off. `attachVideo(userId, quality)` attaches a given user's video, and `detachVideo(userId)` removes it. The teacher's swap button calls `switchCamera(deviceId)` with the second camera's ID.